**Q: Which tools exactly are in the "standard agent toolset" for a self-hosted Managed Agents worker? I assumed it was just a shell.**

It has six tools. `bash` is one, and the other five are the file tools: `read`, `write`, `edit`, `glob` and `grep`. One SDK function returns all six implementations for a self-hosted worker in Claude Managed Agents (beta):

- Python: `beta_agent_toolset_20260401(env)`
- TypeScript: `betaAgentToolset20260401(ctx)`
- Go: `agenttoolset.BetaAgentToolset20260401(env)`

In each language the argument is an `AgentToolContext`, the execution context that defines the working directory and path policy for tool calls. That path policy applies to the five file tools only. It is a guardrail rather than a sandbox, and it places no limit on `bash`.